The organization that owns a Linked billing app (Claude Platform OAuth, beta) can itself be linked by a test user until the app is live. An exception narrows this window. Where Anthropic has limited that organization to billing customers, the link works only while the status is **Testing**, meaning unpublished. Once the app is published, requests billed through the link get `linked_billing_required`.